**Which value do I need to hold on to while my tool runs?** *My worker receives the tool name and arguments from a Claude Messages API response and throws the rest away. A colleague says I'll regret that.*

Keep the `id` of the `tool_use` block. When you return the output, the `tool_result` block has a field named `tool_use_id`, and its value must be that same `id`. Anthropic's weather example shows the pairing. The call:

```json
{
  "type": "tool_use",
  "id": "toolu_01T1x1fJ34qAmk2tNTrN7Up6",
  "name": "get_weather",
  "input": { "city": "San Francisco" }
}
```

The result that answers it sets `"tool_use_id": "toolu_01T1x1fJ34qAmk2tNTrN7Up6"`, an exact copy. You also need the response's full `content`, because it goes back as the `assistant` message in the next request.